**Q: When a non-streaming fallback retry itself errors, do the Python and Go Claude SDKs move on to the next model in my list?**

Neither moves on. With the beta client-side refusal fallback middleware and a non-streaming request, Python, TypeScript, and Java simply raise the error that the retry returned.

Go and PHP raise it as well, with one extra step. If the error was a 400 and the retry included a credit token (the token that a refusal carries under the `fallback-credit-2026-07-01` beta), they first send that retry one more time without the token. In these five SDKs, catch errors around the call even when your fallback list has more entries, since an errored retry doesn't advance to the next one.